**`taskHandler`: the polling loop in the SEP-1686 pseudocode**

`taskHandler` is the private `PendingRequest` method that encapsulates polling in the non-normative TypeScript-style pseudocode (v1 SDKs) of SEP-1686, the Model Context Protocol (MCP) tasks proposal created 2025-10-20 and preserved as a historical record. It calls `getTask`, passes the task to `onTaskStatus`, and sleeps for the task's `pollFrequency` or a default interval, repeating until the task is terminal. Then `getTaskResult` fetches the outcome.

```typescript
let task: Task;
do {
  task = await this.protocol.getTask(this.taskId);
  await onTaskStatus(task);
  await sleep(task.pollFrequency ?? DEFAULT_POLLING_INTERNAL);
} while (!task.isTerminal());

return await this.protocol.getTaskResult(this.taskId);
```